One team wants the plan for a refusal written into the Claude API request as a field. Another team wants SDK middleware to handle it. Claude Platform has a route for each, and both end with a different model taking over the refused request. The first team is describing server-side fallback, whose request field is named `fallbacks`. What the second team needs is called client-side fallback, the route implemented as middleware in the SDKs.